Imagine a PDF attached in the first turn of a Claude API conversation through a signed link, and a fresh signature on that link by the tenth turn. The URL strings differ, but the document behind them is byte for byte the same, so the thinking blocks replayed from earlier turns remain valid. Images follow the same rule. A rotated or re-signed URL that serves the same bytes is not an edit under the preserved-thinking prefix check, the API's test of the conversation before each block.